Audit logs and SCIM provisioning separate two of Anthropic's Claude plans. The Team plan lacks both, although it does have domain capture and single sign-on (SSO). The plan that has both also offers SSO, domain capture, role-based permissions, custom data retention, the Compliance API and a US-only inference option. That plan is Claude Enterprise.